**Changing an existing workspace member in the Claude API**

A change to a member of a workspace is sent to the Claude API as a POST request addressed to that member, with the workspace's ID and the user's ID both placed in the URL. This call is Update Workspace Member:

```
POST /v1/organizations/workspaces/{workspace_id}/members/{user_id}
```

The Workspace Members resource has a second POST operation, Create Workspace Member. The path tells them apart: Create ends at `/members`, whereas Update continues with `/{user_id}`.